Speaking or typing both work as ways to ask Claude for a property to buy or rent, and a first search can be refined afterwards when the user tells Claude their specific requirements. Someone might, for example, ask aloud for rooms in Florence and then add that they want a private bathroom. This depends on having connected idealista, the property service listed in the Claude marketplace.